**What you can read about each listed telemetry destination**

Identity, address, scope and timestamps all appear on a destination in the Claude API's example listing. `id`, `display_name` and `type` (`"telemetry_destination"`) identify it. `endpoint_url` and the string array `header_names` sit beside `state`, `workspaces`, `traces` and `delivery_health`, while `created_at` and `updated_at` hold timestamps. Three of the example values:

```json
{
  "type": "telemetry_destination",
  "state": {"type": "enabled"},
  "workspaces": {"type": "all"}
}
```

Together these eleven fields appear on the TelemetryDestination object in the example response of List Telemetry Destinations (`GET /v1/organizations/telemetry_destinations`).